One hundred percent of the prior year's tax, or 110% when adjusted gross income (AGI) exceeds USD 150k, is the comparison point that Anthropic's Small Business plugin uses for estimated tax payments. Claude is instructed to note whether the user ought to verify their payments against that prior-year figure. The plugin's tax-season-organizer skill calls this step the safe harbor check.